**Connecting a Microsoft work account as a member**

An account picker from the operating system, or else a page in the default browser, is what a Claude for Government member sees when linking Microsoft 365 to Claude Desktop. The picker opens on devices meeting the requirements for brokered sign-in, and the browser is used otherwise. To start, the member goes to **Plugins > Connectors** (on earlier versions, **Customize > Connectors**), finds **Microsoft 365** and selects **Connect**. That entry shows up once an administrator has saved the connector's card.